**Why an added directory's instructions may not load in Claude Code**

Claude Code can be editing files in an added directory while that directory's CLAUDE.md, `.claude/rules/` files or skills have not loaded. File access and the loading of instructions are separate matters. Reading and editing work whichever route you took, but the loading of CLAUDE.md, rules and skills varies with that route. The thing to check is how the directory was added: by the `additionalDirectories` setting, or by the `--add-dir` flag or `/add-dir` command.